**Q: We have three Claude Managed Agents environments: one self-hosted, one cloud with `unrestricted` networking, one cloud with `limited`. Which ones need a host list for the web tools?**

Only the cloud environment with `limited` networking. On October 7, 2026, its `allowed_hosts` list began applying to `web_search` and `web_fetch`. Self-hosted environments and `unrestricted` networking don't limit those two tools.

In the `limited` environment, give the tools access to a host by adding it to `allowed_hosts`. Be aware that the same entry opens that host to the sandbox too. Don't count on the other switches either: `allow_package_managers` and `allow_mcp_servers` contribute no hosts for `web_search` or `web_fetch`.